# Change request: new CA for a three-host Docker Compose MCP tunnel

**System:** a Claude Enterprise MCP tunnel on Docker Compose, with a first host and two added hosts. The team supplied the certificate authority (CA) and its key. An Owner has already added the new CA to the tunnel.

**Preparation, done once.** The deployment command overwrites the files in `data/own-ca/`. Before its first run, and only then, store the output of `sudo cat data/own-ca/ca.crt` in the secrets manager next to the old `ca.key`. Both stay there until the old CA is revoked.

**Implementation.** On the first host, from the deployment directory, with `/path/to` pointing at the new CA:

```bash
sudo install -m 0400 -o 65532 -g 65532 /path/to/ca.crt /path/to/ca.key data/own-ca/ &&
  docker compose run --rm -T setup
```

**Verification.** On that host, change to the directory with the new `ca.crt` and confirm that the new CA signed the server certificate:

```bash
sudo cat /path/to/mcp-tunnel/data/tls.crt | openssl verify -no-CApath -no-CAstore -CAfile ca.crt
```

Any output other than `OK` halts the change, and nothing is revoked. After an `OK`, rerun `docker compose logs --since 1h mcp-proxy` from the deployment directory until `TLS certificate reloaded` appears with a time later than the setup run. If 2 minutes pass without that line, create the proxy and tunnel client containers again. Then copy the new certificate to both added hosts.

**Backout.** This path is open while the old CA is active and has more than 90 days remaining. Repeat the implementation and verification with the saved old files, including the copy to each added host. Complete it before anyone revokes the new CA, keep the old CA unrevoked, and end by revoking the unused certificate.